**Keeping the file explorer left and Claude Code right in VS Code**

To see the file explorer on the left and Claude Code on the right, a user needs VS Code 1.97 or later and must choose sidebar as the Preferred Location in the config. This layout relies on VS Code's secondary sidebar, which the Claude Code extension began supporting in 2.0.56. For turning the terminal progress bar (OSC 9;4) on or off, that release supplied a setting as well.